Deliverables Only is a security control that the Anthropic Cyber Defender Program Requirements (version 1.0, effective November 16, 2026) place on Program Offerings that are Managed Services. It limits what the provider's clients, called Approved End Customers, may receive to finished artifacts: reports, findings and PRs. They get no direct model access, no transcripts and no raw model output. The provider must implement this control and maintain it at all times.